**So I tried a new Claude prompt and it didn't beat my best one, then tried another and it came out slightly cheaper, but within normal eval wobble. I do have more ideas, though!**

Those two results are the stop signal. In an eval-driven cost-reduction search for a Claude app, prompt rounds end when two consecutive variants fail to beat the incumbent, your current best, beyond the noise band. The noise band is the wobble you describe: the amount that results vary between runs. An edge that falls inside it doesn't count as a win, so your second variant is a miss like the first. One miss alone would not have triggered this rule. A separate cap of about 3-4 rounds per model also applies, because the wins come in rounds 1-2.